**Who gets the final say on Claude Code's changes**

Accepting changes on the strength of Claude's own summary gives Claude the last word, which is the non-deterministic arrangement in Claude Code, the one in which Claude decides. To place the final say somewhere that doesn't depend on the model, a user can require that a person approve the merge or rely on branch protection. Both count as deterministic controls.